Noor juggles a bug fix and a feature design in one terminal and wonders which approval rules follow her when she hops between Claude Code conversations. The `/resume` command, typed inside a session with or without an argument, switches conversations, and the one she loads continues in her current session's permission mode.

Plan mode is the exception. A conversation that ended in plan mode resumes in plan mode, even if she launched Claude Code with `--permission-mode` or `--dangerously-skip-permissions`. That exception lapses when the conversation was already open earlier in the same run of Claude Code, such as the one she started in or one she left with `/clear` or `/resume`; it then continues in her current mode. A deny rule removing `ExitPlanMode`, or `permissions.denyInsteadOfPrompting` being on, can also keep plan mode from returning.